**Building the archive URL for Google Cloud**

Yuki is a data platform engineer at a retailer that uses Claude on Google Cloud (Anthropic managed). A seasonal agent has wrapped up, and she wants to archive the store of credentials it used. She has `gcloud` installed but is unsure how the URL is put together.

That store is a vault, archived through the beta Archive a Vault endpoint. On Google Cloud (Anthropic managed), the host is `claude.googleapis.com`, and the project, the `global` location and the workspace come before `/invoke/v1/vaults/$VAULT_ID/archive`:

```bash
curl https://claude.googleapis.com/v1/projects/$ANTHROPIC_GOOGLE_CLOUD_PROJECT/locations/global/workspaces/$ANTHROPIC_GOOGLE_CLOUD_WORKSPACE_ID/invoke/v1/vaults/$VAULT_ID/archive \
    -X POST \
    -H 'Content-Length: 0' \
    -H 'anthropic-version: 2026-10-21' \
    -H 'anthropic-beta: managed-agents-2026-04-01' \
    -H "Authorization: Bearer $(gcloud auth application-default print-access-token)"
```

The bearer token comes from `gcloud auth application-default print-access-token`. The example also sends `Content-Length: 0` for the empty body, plus the version and beta headers.